**Q: Zoom Phone API: how do I read and change an auto receptionist's IVR?**

A: Both actions use one path, keyed by the auto receptionist's ID. The Zoom Phone endpoint inventory in the Zoom plugin of Anthropic's knowledge-work-plugins repository lists exactly two operations under the IVR tag:

```
GET   /phone/auto_receptionists/{autoReceptionistId}/ivr
PATCH /phone/auto_receptionists/{autoReceptionistId}/ivr
```

The GET call retrieves the auto receptionist's IVR, and its operation ID is `getAutoReceptionistIVR`. The PATCH call updates that IVR, and its operation ID is `updateAutoReceptionistIVR`. Each path is relative to the base URL `https://api.zoom.us/v2`. The IVR tag contains no POST or DELETE operation, so get and update are the only two calls it offers.